**The `--sparse` flag of `claude plugin marketplace add`**

`--sparse` restricts the checkout of a Claude Code plugin marketplace to the directories you name. A marketplace is a catalog that Claude Code installs plugins from, and cloning one gets 120 seconds by default. The flag is a fix for `Git clone timed out after 120s` when the marketplace's repository is a monorepo. Run it in your shell:

```shell
claude plugin marketplace add <source> --sparse <paths>
```